**Printing only Claude's reasoning to a terminal, Python SDK**

*For a teaching demo I'd like students to see how Claude Opus 5.6 reasons about a puzzle. What do I pass, and what do I print?*

Request summarized display, then print the `thinking` field of every `thinking_delta`, the stream increment that carries thinking text. Here `client` is your Anthropic Python SDK client:

```python
with client.messages.stream(
    model="claude-opus-5-6",
    max_tokens=64000,
    thinking={"type": "adaptive", "display": "summarized"},
    messages=[{"role": "user", "content": "Solve this river-crossing puzzle"}]
) as stream:
    for event in stream:
        if event.type == "content_block_delta" and event.delta.type == "thinking_delta":
            print(event.delta.thinking, end="", flush=True)
```

Without `"display": "summarized"`, Claude Opus 5.6 returns empty thinking text. Plan the demo around the timing too: on Claude Opus 5.6 and Claude Sonnet 5.6, a summary arrives only when its thinking block has finished, so students will see a wait before it prints.